**Which callbacks does a proxy handler need in the Zoom Windows Meeting SDK?**

The proxy-detection pattern in the Zoom plugin (partner-built, in Anthropic's knowledge-work-plugins repository) includes `network_connection_handler_interface.h`, subclasses `INetworkConnectionHandler`, and overrides three methods: one for finished proxy detection, one for proxy settings and one for SSL certificate verification. Authentication is safe to start once `onProxyDetectComplete()` has fired, so the example sets a flag there.

```cpp
#include <network_connection_handler_interface.h>

class MyNetworkHandler : public INetworkConnectionHandler {
public:
    void onProxyDetectComplete() override {
        // NOW safe to proceed with authentication
        g_proxyDetected = true;
    }
    void onProxySettingNotification(IProxySettingHandler* handler) override {
        // Handle proxy settings if needed
    }
    void onSSLCertVerifyNotification(ISSLCertVerificationHandler* handler) override {
        // Handle SSL cert verification if needed
    }
};
```

The handler is only needed behind a corporate proxy or for SSL certificate handling.